**Briefing: the Pipedrive connector for Claude**

Pipedrive is a CRM, a customer relationship management system that holds records such as deals, contacts, organisations and activities. The Claude marketplace lists a Pipedrive connector that links Claude directly to this CRM. A user can then find deals, update records, manage activities and work with live CRM data by writing requests in natural language, without moving back and forth between applications.

**Origin and access.** The listing presents it as the official connector, built and maintained by Pipedrive itself. It says that authentication runs through secure OAuth and that Claude works with live data within the permissions the user already holds in Pipedrive.

**Requirements.** According to the listing, no coding or custom integration is needed, and the connector is available on all paid Pipedrive plans.

**Capabilities.** Five key features are named in the listing:

1. Finding deals, contacts, organisations, activities and customer information.
2. Creating CRM records and updating them through natural-language requests.
3. Keeping deals, contacts and organisations up to date.
4. Reviewing pipeline progress, recent activities and customer interactions.
5. Adding notes and scheduling follow-up activities.

Two of these, finding and reviewing, read information from the CRM. The other three change what is stored in it, by adding records, revising them or attaching notes and follow-ups. The listing sums up the purpose as letting users "securely search customer information, update records and complete everyday sales tasks without switching between applications."